**User scope across Claude Code surfaces**

User scope enables a Claude Code plugin for you in every project on one computer. The terminal, the desktop app's local sessions, and the VS Code extension all read the same settings files, so a user-scope plugin installed in any one of them is available in the other two on that computer. Cloud sessions are the exception. A cloud session, including one in the browser at claude.ai/code, doesn't load the plugins in your local settings.